**Must we get a Compliance Access Key when all we have is one Claude Console organization?**

*Small team, nothing linked to anything. The name made me think that key was mandatory for the Compliance API.*

A Claude Console organization with no parent organization is called standalone. It is not part of a Claude Enterprise tenant, and it uses Admin API keys for the Compliance API. Send requests to `https://api.anthropic.com`, pass the key in the `x-api-key` header, and include `anthropic-version`.

An Admin API key with the `read:compliance_activities` scope can read the Activity Feed at `GET /v1/compliance/activities`. The content endpoints (chats, files, projects, project attachments, and sessions) are a separate matter: they serve Claude Enterprise data only.